**Iterating with a prompt evaluation pipeline**

A prompt evaluation pipeline, which scores a Claude prompt through automated testing, lets developers iterate with confidence. After changing the prompt, the developer can immediately see whether the change improved performance or hurt it. The pipeline marks the difference between guessing that an edit helped and knowing that it did.